**Q: If I switch off the Compliance API through Terraform for a week and then switch it back on, the events from that week get filled in afterward, right?**

No, they are lost. In the Anthropic Terraform provider, the `anthropic_compliance_settings` resource has a single required argument, `state`, of type Attributes, and that argument turns the Compliance API on or off. Turning it off stops activity recording, and missed events can't be recovered. A week with the Compliance API off therefore leaves a week-long gap in recorded activity, and re-enabling it does not bring those events back. Because `state` is required, every `anthropic_compliance_settings` block has to include it, so review any change to that argument with this loss in mind before applying it.